A customer writes that the office devices keep dropping their connection. Routing this ticket with Claude can take two decisions. The first picks among "Technical Issues," "Billing Questions" and "General Inquiries," and here the technical category fits. The second chooses a narrower intent within that category, in this case Network Connectivity. Tickets on the other branches could end at Refund Requests (billing) or Order Status (general). The first decision belongs to the top-level classifier and the second to a sub-classifier.